**What are the rules for conversation history after switching to Claude Opus 5.6, and do they depend on my old model?**

Two hold for every starting model. When a conversation changes models, keep sending its full history. If you use compaction, leave room for long summaries.

Another pair depends on where you start. Coming from Claude Opus 5.5, 5, 4.8, 4.7, 4.6, 4.5, or 4.1, or from Claude Sonnet 5.5 or Claude Sonnet 5, keep earlier turns unchanged and send every thinking block back. Code that rewrites past messages or filters out thinking blocks needs fixing. Claude Sonnet 5.6 is the one starting model whose migration checklist leaves out that pair, though the full-history and compaction steps still apply to it.